`GET /v1/organizations/rbac_roles/{rbac_role_id}` returns a single custom role from a Claude Enterprise organization, selected by its ID. It belongs to the Admin API's read-only custom-role endpoints and requires an Enterprise Admin API key with the `read:members` scope. The Python SDK wraps it as `retrieve`, which takes the role ID as its argument:

```python
client = anthropic.Anthropic()

role = client.beta.organization.rbac_roles.retrieve("rbac_role_01CdEfGhIjKlMnOpQrStUv")

print(f"id: {role.id}")
print(f"display_name: {role.display_name}")
```